Deciding which assigned tickets come first, looking into a ticket's conversation and history, and producing a support summary built from live ticket data are all tasks that a Zendesk Support user can carry out in Claude. The plugin that supports them is Zendesk MCP Bridge, which draws on the Zendesk account and permissions the user already holds and requires joining the Zendesk Bridge Open EAP.